**Q: Our scheduler keeps setup and run hours for finished jobs in her own Excel workbook. Is that good enough for the data-consolidate skill in Claude for Manufacturing?**

Yes, that counts. The data-consolidate skill notes that routings and actuals are often a spreadsheet someone keeps, and it treats such a spreadsheet as a complete input.

What you are describing is what the skill calls operation actuals: setup and run hours per closed production work order and operation. They can come from NetSuite closed work orders where licensed, or from Infor M3 work order operations. Otherwise they come from an export or an Excel sheet, as CSV or XLSX. The file is recognized by its header, so an actuals file needs to carry a production work order, an operation and the hours booked against it.